A parent organization that wants token usage per child organization can get rows labeled with each child's UUID from the Claude API's Get Token Usage By Dimension endpoint, which is in beta. Children with HIPAA readiness enabled don't appear in the report. The UUID shows up only when the request groups by `organization_id`, and otherwise that field is null.

```
GET /v1/organizations/analytics/usage?starting_at=2026-03-01T00:00:00Z&group_by[]=organization_id
```